Booleans, numbers, quoted strings and inline lists can all be stored in the YAML frontmatter of a Claude Code plugin's `.local.md` settings file. These sample lines give one of each, in that order:

```yaml
strict_mode: false
max_file_size: 1000000
custom_path: "/path/to/data"
allowed_extensions: [".js", ".ts", ".tsx"]
```

Further sample entries are `enable_logging: true`, `notification_level: info`, `retry_attempts: 3` and `timeout_seconds: 60`. All of them come from the Advanced Configuration template for `.claude/my-plugin.local.md`, which the plugin-settings skill in the plugin-dev toolkit includes among its examples.